With no earlier version of the Claude CLI binary (the agent helper) on a device, a failed download of that binary stops sessions in the Claude tab of Claude Desktop on third-party (3P) from starting. The user sees one of three messages: "Host Claude Code binary not available. Check that the download completed.", **Couldn't install Claude Code**, or **Couldn't download Claude Code**.